The Clips reference in the partner-built Zoom plugin for Claude reports the coverage of the Zoom Clips API as 13 endpoint operations, 11 path templates and 7 tags. Tags are the groups under which the operations are listed. The Clips tag holds 3 operations, Collaborator holds 1, Comment holds 2, Download holds 1, Single holds 1, Transfer holds 2 and Upload holds 3.